Monday's deployment of an internal route-notes summarizer at a waste-collection company depends on a beta for Claude Platform on AWS. The schedule has a single prerequisite, "terms agreed," and the developer wants to know whether that's the whole gate.

There are two. Access to Enterprise Frontier Safeguards (EFS, in beta) comes only after the organization accepts the terms and Anthropic has a record that the organization doesn't process protected health information (PHI). If the Verification Portal (https://portal.anthropic.com) asks about PHI, the admin follows its prompts. If it doesn't ask, the admin asks the Anthropic account team to add the record.

The record rules out HIPAA readiness for that organization. A company with both a Business Associate Agreement (BAA) and Legacy Zero Data Retention (ZDR) shouldn't make this confirmation for its current organization and should use EFS in a new one.